**How wide should my vector column be for `voyage-4`, and how do I get the vectors out in Python?**

Plan for 1024 floating-point numbers per vector, which is the default dimension of Voyage AI's `voyage-4` embedding model. The model also supports 256, 512 and 2048 dimensions.

With the `voyageai` Python package, pass a list of strings to `embed()`:

```python
import voyageai

vo = voyageai.Client()  # reads VOYAGE_API_KEY

texts = ["Refunds take five days.", "Shipping is free.", "Returns need a receipt."]

result = vo.embed(texts, model="voyage-4", input_type="document")
print(result.embeddings[0])
```

`result.embeddings` is a list holding one vector per input text, so these three strings give three vectors, and `result.embeddings[0]` belongs to the first string. A model API key from MongoDB Atlas requires `voyageai` 0.3.7 or later.